**Q: I run a small regulatory team at a firm that is starting to use Claude. What kinds of compliance work does Anthropic suggest bringing to it?**

Anthropic's Claude for legal adoption roadmap names five use cases for compliance and regulatory teams:

- Regulatory filing preparation and review
- Audit response and gap analysis
- Policy drafting and jurisdictional comparison
- AI governance and vendor review
- KYC/AML (know your customer / anti-money laundering) screening and escalation

The roadmap describes these teams as working across structured filings and unstructured guidance, much of it in regulated jurisdictions, and says Claude can improve accuracy and timeliness across the program. Anthropic presents its practice-area lists as illustrative rather than exhaustive, and it notes that the work legal teams tend to bring to Claude first gets human review before it ships.